The `build-eval` subcommand, invoked as `/claude-api build-eval`, creates an eval when a project lacks one. It matters when tuning Claude API latency because a change is not called a win until an eval shows that quality held and a measurement shows that the wait dropped. Without an eval, changes remain proposals, and any timings are labeled "quality not checked".